# Design note: one schema per message thread

**Problem.** A recipe-extraction service returns structured data from Claude and has clients in seven languages. It uses message threads (beta, header `message-threads-2026-08-12`), which keep the conversation on the server between turns, through each SDK's helper. The first draft asked for an ingredient list on turn one and a shopping plan, in another shape, on turn two.

**Constraint.** That draft cannot run on one thread helper. The output format is given when the helper is created, and a later turn can't switch to another.

**Decision.** The team defines one `Recipe` schema that covers both results and supplies it at creation.

**How each client reads the parsed value:**

- **Python and TypeScript** call `thread.parse(...)`.
- **C#** creates the helper with `client.Beta.Messages.Thread<T>(...)`, using the recipe type as `T`.
- **Java** creates the helper with `thread(...)` and `outputConfig(MyClass.class)`, naming the recipe class.
- **Go** points `Params.OutputConfig.Format.Schema` at a struct, and `Send` unmarshals into that struct.
- **PHP** names a model class in `outputConfig`; `send()` then sets `parsed` on the text blocks.
- **Ruby** passes `output_config: {format: MyModel}` to `thread(...)` and reads `reply.parsed_output`.

**Consequences.** The seven clients differ in where the result appears: from a dedicated method in Python and TypeScript, in a struct in Go, on text blocks in PHP, and on the reply in Ruby. Shared tests should compare the extracted values, not the call sequence. A schema revision takes effect only for helpers created after it, since existing ones keep the format they began with.